The `status` value `"deleted"` is how the official MCP Registry, the preview registry of Model Context Protocol (MCP) servers, marks a server that it has removed. Setting it does not erase the entry: the server's metadata remains accessible via the MCP Registry API. Aggregators may then remove the server from their indexes. In extreme cases, for example when the metadata itself is unlawful, the registry may overwrite or erase the server's metadata.